Feedback on a Canva design that is specific, prioritized and actionable is the stated output of one skill from the developer Automations.app. That skill is among the Canva workflows in the Claude marketplace plugin Canva Design Skills - Automations.app, where it appears in the list of included skills as canva-design-review.